A Claude Code user who wants to call a web skill directly, instead of describing the job in a prompt, can use one of five slash commands. For web search the command is `/tavily-search`, for content extraction it is `/tavily-extract`, and for crawling a website it is `/tavily-crawl`. URL discovery uses `/tavily-map`, while cited research reports use `/tavily-research`. All five come with the Tavily plugin from the Claude marketplace.